An investment analyst is sizing up a parent company. She wants to know which businesses it owns, how its staff numbers have moved month by month, and how those staff divide by role and rank. Before adding anything to Claude, she checks which specific operations a workforce data plugin offers.

The Claude marketplace page for Aura, a plugin for company intelligence and workforce analytics, lists six tools:

```
find_companies
get_company_subsidiaries
get_monthly_headcount
analyze_employee_growth
breakdown_by_job_function
analyze_seniority_levels
```

Going by the names, `find_companies` and `get_company_subsidiaries` relate to locating the company and the businesses under it. `get_monthly_headcount` and `analyze_employee_growth` relate to staff numbers over time, while `breakdown_by_job_function` and `analyze_seniority_levels` relate to role and rank. The names of Aura's six tools line up with each part of her question.